**The Zeeg plugin for Claude: an overview**

Zeeg is a plugin listed in the Claude marketplace. It brings three parts of a Zeeg account within reach of Claude: scheduling, the CRM (customer relationship management records of people and companies) and AI phone agents, which the listing also calls voice agents. A user who adds the plugin can book and move meetings, keep CRM records clean, and review and tune voice agents, all from Claude.

The package has two kinds of component. One is the Zeeg connector, which links Claude to the Zeeg MCP server at api.zeeg.me. That server is hosted in Germany. The other kind is the skill, a named set of instructions for one type of job, and the plugin ships with three:

- agent-tuning, for the AI phone agents
- booking-operations, for meetings
- crm-hygiene, for CRM records

These components depend on one another. Each of the three skills carries out its work through the Zeeg MCP tools, so the skills describe what to do and the connection to api.zeeg.me is how the plugin reaches Zeeg. The three skills also line up with the three areas of work: one for scheduling, one for the CRM and one for voice agents.

The marketplace listing makes one statement about the phone calls themselves. According to the listing, every voice agent call begins by informing the person on the line that the caller is an AI and that the call is recorded and transcribed.